**The Claude logo on a button: color, position, size**

The Claude logo on a sign-in or Linked billing button (Claude Platform OAuth, beta) comes before the words and is filled with `#D97757`. Light and dark buttons share that color, and so does the standalone `claude-logo.svg` file. At the default 14-pixel font size, on a page with a 16-pixel root font size, it measures 20 by 20 pixels and sits 10 pixels from the label.

```css
.claude-button svg {
  flex: none;
  width: calc(20em / 14);
  height: calc(20em / 14);
}
.claude-button path {
  fill: #D97757;
  stroke: none;
}
```